A sports club's newsletter generator uploads match reports on Saturday with a one-day lifetime and saves their IDs. Sunday-morning summaries work, but a Monday job reusing the same IDs breaks.

Those uploads have passed their expiry. In the Claude Files API, `expiresInSeconds` sets when a file expires, counted from the upload, and a message that references an expired file fails. That includes a `document` block such as `['type' => 'document', 'source' => ['type' => 'file', 'fileID' => $file->id]]` in the Anthropic PHP SDK.

Since the expiry can't be changed afterwards, the fix belongs in the upload, with a value that outlasts the final job (SDK 0.43.0 or later, no beta header):

```php
use Anthropic\Core\FileParam;

$file = $client->files->upload(
    file: FileParam::fromString($content, 'match.txt', contentType: 'text/plain'),
    expiresInSeconds: 604800, // 7 days
);
```